Amira reviews pull requests for an open-source library. She keeps finding work that was ticked off as done in Claude Code while the linter still reports errors, and she reopens those items by hand.

The `TaskCompleted` hook event in Claude Code fits this problem. A hook is a user-defined handler, such as a shell command, that Claude Code runs automatically at a given point in its lifecycle. `TaskCompleted` runs when a task is being marked as completed, and its purpose is to enforce completion criteria, such as passing tests or lint checks, before a task can close.

Amira writes a command hook that runs the project's linter. When the linter fails, the script prints the problem to stderr and exits with code 2. The task is then not marked as completed, and the message goes back to the model as feedback. The event has no matchers and fires on every occurrence.